**Q: Can one error handler catch every "this feature can't be customer-billed" case in Linked billing? I was going to check for HTTP 400.**

Checking for a 400 alone would miss one of the two cases. Linked billing, the Claude API beta for charging usage to a customer's linked Claude organization, reports them differently:

- **Billable code execution:** a request that bills a customer and uses these features is refused by the API with a 400.
- **Message Batches:** a batch request marked for the customer gets its own `errored` result with an `invalid_request_error`. Nobody is billed for it, and the other requests in the batch run as usual.

Handle the first where you make the call and the second where you read batch results. In both cases, resend the work as a request that your organization pays for.